**Q: Zoom keeps throwing 47xx OAuth errors at me. Where do I even look?**

Go by the error code. The `zoom-oauth` skill of the partner-built Zoom plugin in Anthropic's knowledge-work-plugins repository routes troubleshooting this way. For 4709, a redirect URI mismatch, start with `troubleshooting/redirect-uri-issues.md`; the skill calls this the most common OAuth error, and the `redirect_uri` must match the app configuration exactly, including any trailing slash. For token errors in the 4700-4741 range, begin with the diagnostic workflow in `troubleshooting/token-issues.md`. For 4711, which the skill treats as a scope error because the token's scopes don't match the client's scopes, open `troubleshooting/scope-issues.md` to find mismatch causes. Error code tables are in `troubleshooting/common-errors.md`.